Before recommending an add-on to a friend who trades on Bitpanda, Tomasz, a freelance web developer, wants to see exactly which functions it gives Claude. A one-line description is not enough for him; he wants the names.

The Bitpanda Claude Plugin's page in the Claude plugin marketplace answers this under the heading Tools, where twelve names appear. Six begin with "get": get_portfolio_history, get_portfolio_holdings, get_ticker, get_api_key_info, get_crypto_asset_networks and get_margin_leverage_multipliers. The other six begin with "list": list_assets, list_available_currencies, list_operation_history, list_cards, list_card_transactions and list_earn_configs. Tomasz can send his friend these twelve names along with the listing's own description, which says the plugin's skills let the assistant analyse a portfolio, monitor live crypto markets, query account data, track asset prices and evaluate trading performance on Bitpanda.